**Q: I imported a server into the MCP Inspector from its Server Card and now there's a `serverCard` field in my catalog. That's a saved copy of the card, right?**

No, the card itself isn't stored. In a catalog entry, `serverCard` records only where the imported server's Server Card came from. It has two forms, distinguished by `kind`:

- `{ "kind": "url", "cardUrl" }` points to the card by its URL.
- `{ "kind": "inline", "catalogUrl", "identifier" }` is used for a card that sits inline in a catalog, and it names that catalog's URL and an identifier.

The field has no default value. Its purpose is to keep the card's origin alongside the rest of the server's Inspector settings.